`/claude-api managed-agents-onboard` arrived in Claude Code 2.1.290 in two forms. Given a URL, it sets up the Managed Agents pattern that the page describes, producing it as `ant apply` files. Given a quickstart name, it builds that Console quickstart template with the `ant` CLI; `deep-researcher` is one such template.

```
/claude-api managed-agents-onboard <url>
/claude-api managed-agents-onboard <quickstart-name>
```